**Porting our EFS bucket tooling from Python to Rust. Any surprises?** *The Python version parses the error text to get the refusal code.*

Two things change in the Anthropic Rust SDK for customer-owned storage requests in Enterprise Frontier Safeguards (EFS, in beta). First, you have to turn on the Admin API methods with the `admin` feature:

```bash
cargo add anthropic --features admin
```

Second, your parsing approach won't carry over. The Python SDK's error text holds the whole response body, including `error.details.error_code`, but in Rust the error's text doesn't hold the body. Call `error_code()` on the API error to get the code. Authentication is unchanged: set an `org:admin` access token in `ANTHROPIC_AUTH_TOKEN` and unset `ANTHROPIC_API_KEY`.